Someone downgraded to User after turning on Identity Provider group mappings for JIT or SCIM provisioning can get help from a colleague who still holds Admin or Owner rights in the same organization. That colleague reinstates the lost Admin or Owner role by changing it back in settings. The location depends on the product: Settings > Members for Claude Console, and Organization settings > Organization for Claude.